**Q: I'm reading the email-agent demo in Anthropic's claude-agent-sdk-demos repo. What actually picks up my listener scripts and runs them?**

That job belongs to `ListenersManager`, a TypeScript class in `ccsdk/listeners-manager.ts`. A listener is a script that exports a `config` object and an async `handler` function that reacts to events such as a new email. `ListenersManager` loads those scripts, builds the context object each handler receives, and runs the handlers when a matching event occurs.

It finds the scripts relative to the current working directory and stores them in a `Map` keyed by each listener's `id`:

```typescript
private listenersDir = join(process.cwd(), "agent/custom_scripts/listeners");
private listeners: Map<string, ListenerModule> = new Map();
```

The key is `config.id`, not the file name, so that is the value you use to look a listener up.